Tool search fits a specific shape of agent on the Claude API: many tools available, few of them relevant to any one request. Claude searches the tool set and loads only the schemas that are relevant, where a schema is a tool's definition. The rest stay out of context, so the developer does not have to place every schema there upfront.